An integration developer needs one extra header value sent when her Terraform configuration lists agents. She worries that setting it will replace the values that already go out with the request.

In the Anthropic Terraform provider (public beta), the `anthropic_beta_bedrock_agents` data source handles this with its optional `betas` argument, a list of strings. The values in it are sent in the `anthropic-beta` header in addition to two other sources: `managed-agents-2026-04-01`, which is always sent, and the provider's own `betas`. Nothing is displaced, and she does not have to list `managed-agents-2026-04-01` herself.

```hcl
variable "extra_betas" {
  type = list(string)
}

data "anthropic_beta_bedrock_agents" "agents" {
  betas = var.extra_betas
}
```

If she leaves `betas` out of the block, the header still carries `managed-agents-2026-04-01` along with the provider's `betas`.